**scVI-Tools skill bundle for Claude**

The scVI-Tools skill bundle is a bioinformatics skill for Claude that provides access to deep learning-based single-cell analysis. It relies on scvi-tools and the scVerse ecosystem. Although its name says "bundle", it is packaged as a single skill, named `scvi-tools`, which is downloaded as one ZIP file. That one skill can be installed in Claude Code or uploaded in Claude.ai, and it spans tasks from batch integration to perturbation analysis.